**Q: I just agreed to sponsor an MCP proposal. If I update the status in the file, am I done? And if the GitHub label disagrees with the file, which one counts?**

A: Updating the file is only half of it. SEP-1850, the Model Context Protocol process proposal created 2025-11-20, says sponsors must apply pull request labels matching the status of the SEP (the proposal), such as `draft`, `in-review`, `accepted` or `final`. The label and the markdown `Status` field should stay in sync, so moving the file to In-Review means applying `in-review` too.

When the two disagree, go by the markdown file. It's the canonical record, versioned together with the proposal, and the label complements it. SEP-1850 is Final and preserved as a historical record, so later changes aren't reflected in it.